Tag naming and tag nesting are the two matters to get right when XML tags structure a prompt for current Claude models, including Claude 4.6 and later models and Claude Haiku 4.5. Names should be descriptive and stay consistent across prompts. Nesting suits content with a natural hierarchy, such as documents placed inside `<documents>` with each one inside `<document index="n">`:

```xml
<documents>
  <document index="1">...</document>
  <document index="2">...</document>
</documents>
```